Tom, a student learning prompt engineering, has stalled because he believes his first draft must already be long and elaborate before he can test anything. The prompt evaluation lesson in the Claude Academy course "Claude with Google Cloud's Vertex AI" starts much smaller.

Its first version, labeled Prompt v1, is a short Python f-string:

```python
prompt = f"""
Please provide a solution to the following task:
{task}
"""
```

The `{task}` placeholder receives a task description from the evaluation dataset, the set of test inputs in which every entry has a `"task"` property. The lesson's goal is a Claude prompt that returns clean Python, JSON or regex for AWS tasks, yet this template mentions none of that. Tom can likewise begin with a minimal template and move on to building his test data.